**Planning note: 2026 dates for Claude Enterprise artifact admins**

Several artifact templates, the starting points users choose when they create an artifact in Claude, change state on Enterprise plans on fixed dates. Team plans already have all of the templates below on by default.

| Date | What changes |
|---|---|
| October 15, 2026 | Docs, Slides and Design turn on by default on Enterprise plans |
| November 20, 2026 | Data turns on by default on Enterprise plans |
| December 14, 2026 | Standalone Claude Design at claude.ai/design closes |

**Before October 15.** Turn off any of Docs, Slides or Design that you don't want to be on.

**Before November 20.** Data produces dashboards, data stories, narrated short videos and letters from a data warehouse or connected apps, and each chart displays its query and last refresh. You can turn it on ahead of the date.

**Before December 14.** Standalone Claude Design keeps its own switch in Organization settings > Claude Design, apart from the Design template. Existing projects remain at claude.ai/design until the closure, and up to 60 of them also appear in the Artifacts tab. Anything that moves to Claude, whether a project or a design system, becomes an artifact, so leave Artifacts and Design systems on. Where your Enterprise plan uses custom roles, each user's role needs both as well.

**Off by default on Enterprise.** Three beta templates have an off default on Enterprise plans. Motion (beta), limited to Team and Enterprise plans, makes animated explainers, charts and walkthroughs with MP4 export. Sheets (beta), for spreadsheets with cross-tab formulas and shared cell editing, and Whiteboards (beta), a shared board for ideas, stay off until an owner turns them on.